**A teammate asked for a higher spend limit and then left the company. Their request has vanished from my API results. Is pagination dropping rows?**

Their departure explains it. In the Spend Limits API for Claude Enterprise organizations, `GET /v1/organizations/spend_limit_increase_requests` leaves out any request whose requester is no longer a member of the organization. A spend limit increase request is what a member creates by clicking **Request more usage** in claude.ai, and the list covers only those from people who still belong to your org.

If you compare this list against your own records, expect requests from former members to be missing even after you have paged through every result. Listing requires an Enterprise Admin API key with the `read:spend_limits` scope.